The `draft-announcement` command in the partner-built Slack plugin stops at a saved draft and does not post the announcement. In its fifth and final step, Claude is told to let the user know that the draft is ready in Slack. Reviewing the draft and sending it are left to the user, who does both from the Slack client.